A profitability figure for sales reps has to indicate a company's health to people who may lack finance literacy, and it should be graspable at once. "How much they keep after direct costs" is an idea that passes both tests, in the view of the S&P Global plugin's Sales / Business Development tear sheet reference. On those grounds the reference passes over EBITDA and net income and holds that the one profitability metric to show a sales audience is gross margin.